Anyone tracking seconds beside dollars on the Claude API should separate two ways of saving money with thinking depth. One shortens response time: simply choosing a lower level of `output_config.effort` on a model that offers it. The other lengthens it for part of the traffic, since a task whose cheap attempt fails takes twice the wall-clock time once its second, deeper attempt is counted. That second approach is known as re-running failures at higher effort.